**Q: Is there a knob for how hard Claude works on an answer? And will turning it mid-chat wreck my cached prompt?**

The knob is called effort. This Claude Platform setting controls how many tokens Claude spends on a response, so it is a trade between thoroughness and token efficiency.

Changing it partway through a conversation is covered by per-message effort. You supply a per-message `output_config`, and the new effort level applies to later turns. Doing it this way keeps the prompt cache, the stored prompt prefix that Claude Platform reuses to cut processing time and cost. A coding assistant could, for example, change effort when a session moves from debugging to quick follow-up questions.